`OfUserToolConfirmation` is the event variant in the Anthropic Go SDK (beta) that answers a paused tool call in a Claude Managed Agents session. It points to a `BetaManagedAgentsUserToolConfirmationEventParams` with two fields set: `ToolUseID`, the ID of the streamed event whose permission evaluated to `ask`, and `Result`, the allow or deny decision. The event goes out through `client.Beta.Sessions.Events.Send`.

```go
// current: the streamed event that evaluated to ask; result: allow or deny
_, err := client.Beta.Sessions.Events.Send(ctx, session.ID, anthropic.BetaSessionEventSendParams{
    Events: []anthropic.BetaManagedAgentsEventParamsUnion{{
        OfUserToolConfirmation: &anthropic.BetaManagedAgentsUserToolConfirmationEventParams{
            ToolUseID: current.ID,
            Result:    result,
        },
    }},
})
```